A mistyped ID and a mistaken path look identical from the client side when opening a Claude Managed Agents (beta) stream: both return 404, as does a missing managed-agents beta header. Once the IDs and the header check out, inspect the end of the URL. A thread is streamed at `/threads/{tid}/stream`, with no `events` segment in it. The variant `/threads/{tid}/events/stream` is not an endpoint, since the ending it borrows works at session level only. That session-only ending is `/events/stream`.